# Troubleshooting: Claude in Chrome Won't Work on a Website

**Symptom:** You give Claude in Chrome a task on a particular site, and Claude doesn't open the page or act on it.

**Applies to:** Claude in Chrome on paid plans. Cause 3 applies to Team and Enterprise plans only.

## Cause 1: The site needs your approval first

Certain websites require approval for every action Claude takes. Navigating to one brings up a **New permissions required** prompt, and Claude asks for permission before accessing the page or doing anything on it.

*Fix:* Look for the prompt where you are working, whether that is the extension side panel, Claude Cowork, or Claude Code, and answer it.

## Cause 2: You declined the action

Picking "Decline" on the prompt prevents Claude from taking the action it asked about.

*Fix:* Try a different approach to reach the same goal, or skip the task.

## Cause 3: Your organization restricted the site

Admins on Team and Enterprise plans can configure two organization-level controls. An allowlist restricts Claude to approved sites only, so a site that isn't on the list is out of reach. A blocklist keeps Claude away from specific sites, and it applies regardless of user permissions. A permission you granted yourself therefore does not override a blocklist entry.

*Fix:* If you are on a Team or Enterprise plan and can't access a site with Claude, your organization may have restricted it. Contact your admin for more information.